**Q: My understanding is that the tax-season-organizer skill won't put a dollar figure on my underpayment penalty. Is that correct, and why not?**

That's correct. The tax-season-organizer skill in Anthropic's small-business plugin tells Claude to flag that a penalty applies when a quarterly estimated payment was missed, but never to estimate the amount. According to the skill's calculation-assumptions reference, underpayment penalty and interest are computed per quarter on Form 2210, and the computation depends on prior-year figures that the skill does not have. The skill therefore has Claude send the penalty question to the owner's accountant, while it still names the missed payment by amount and date.